How much of a Claude API bill goes to thinking? A developer who keeps per-request usage logs may be able to answer that without estimating, because the usage data can report thinking tokens as their own count. The condition is that the response includes the field. Where it does, the number sits inside the output token details, at the path `usage.output_tokens_details.thinking_tokens`, and it serves as a direct meter of thinking spend.